# Lesson: identity and access on AWS KMS and Google Cloud KMS keys

Before Anthropic accepts a customer-managed encryption key (CMEK), verification has to find the key tied to the right Anthropic organization and usable by Anthropic. The providers express these two things differently.

**Identity.** AWS KMS carries the organization in the key policy, as an `org_uuid` condition listing the organization's UUID with the `org_` prefix left off. Google Cloud KMS carries it as an organization label whose value is the organization ID in lowercase. Azure Key Vault, for comparison, uses an organization tag on the key's current version. An error in any of these fails verification.

**Access on AWS.** Anthropic's role needs its access written in the key policy itself, and access granted through IAM instead doesn't pass. Where the policy has a `compartment_uuid` condition, that condition must name the compartment ID of each workspace the key is attached to. Read the policy with:

```bash
aws kms get-key-policy \
  --region <REGION> \
  --key-id <KEY_ARN> \
  --policy-name default
```

**Access on Google Cloud.** Anthropic's service account needs a grant on the key, which this command lets you check:

```bash
gcloud kms keys get-iam-policy <your-key-name> \
  --project=<your-project-id> \
  --location=<region> \
  --keyring=<your-keyring-name>
```

One cause of a blocked grant is the domain restricted sharing organization policy, which needs an exception. Look at the key's state as well: verification requires an enabled primary version, so a disabled or destroyed version fails it.